Knowing a marketplace exists in a Claude Enterprise organization is not enough to configure it by API, because the calls take its ID, a value such as `marketplace_01Lp8uM5qS1yG6tV3aW4kQ7r`. `GET /v1/organizations/plugin_marketplaces` finds that ID, and `GET /v1/organizations/plugin_marketplaces/{marketplace_id}` then looks the marketplace up. To give its plugins a default for who can use them, which the Plugins API calls a default installation setting, send `POST /v1/organizations/plugin_marketplaces/{marketplace_id}`.